**Q: How do I run the tests for the storefront MCP server in commerce-agents, and what do they connect to?**

Use pytest on the server's `tests` directory in the anthropics/commerce-agents repository:

```bash
pytest shopping-agent/managed-agents/storefront-mcp-server/tests
```

The suite connects to storefront-mcp-server over an in-memory MCP session. Through that session it exercises the tool table in the server's README, which covers the 13 storefront tools that a hosted shopping agent on Managed Agents calls. Those include reads such as `search_products` and `get_orders` and writes such as `add_to_cart` and `save_memory`.